After a wedding planning bot swaps its tone instructions partway through a chat, some requests come back rejected. The developer expected a higher bill at worst, having seen benchmarks where such edits went through.

The cause may be prefix checks on thinking blocks. A thinking block is the model's reasoning from an earlier reply. On the Claude API, editing the system prompt of a conversation that sends one back can get a 400 error on Claude Fable 5.1, Claude Opus 5.5, Claude Sonnet 5.5, and Claude Haiku 5.5. Anthropic's October 2026 cache tests accepted those edits because they left `prefix_mismatch_behavior` unset and the API let the failing thinking blocks through.

The bot should not count on acceptance. It can keep the system prompt fixed and deliver the tone change as a mid-conversation system message, which in those tests also read the full prompt cache.